"Trusted by millions since 2007" is a claim made by MindMeister in its Claude marketplace listing. The same description presents the product as an easy tool for two purposes, exploring ideas and putting information into visual form, and sums up the workflow as "Map them, store them, share them." These are MindMeister's words about its own mind map tool.